**Aren't `active-share-change` and `peer-share-state-change` interchangeable in the Zoom Video SDK for Web? I was planning to reuse one handler that reads `payload.state`.**

They are different events, and their payloads differ, so that handler would fit only one of them. `active-share-change` fires when someone starts or stops sharing, and its payload is `{ state: 'Active' | 'Inactive', userId }`. `peer-share-state-change` fires when a peer's share state changes, and its payload is `{ action: 'Start' | 'Stop', userId }`. Both carry `userId`, but the field name (`state` versus `action`) and its values differ. For rendering a received share, the partner-built Zoom plugin's screen-share guide listens to the first one:

```javascript
client.on('active-share-change', async (payload) => {
  const { state, userId } = payload;
});
```